**We use Anthropic's Claude for Financial Advisors plugin, and our portfolio platform finds accounts and runs reports but doesn't send positions. I assume that means I need to supply the holdings myself?**

Yes. The plugin's rules in `partials/rules/report-only-systems.md` say that a system of this kind supplies no holdings, so the holdings come from the advisor. That covers each holding's quantity, market value and cost basis. You can provide them in any of three ways: an upload, an export or a paste. Claude is instructed not to fill the gap by inferring holdings from an account's current value or from a report that it ran in the portfolio system.